**No errors from our LLM gateway, so prompt caching in Claude Code must be working fine, right?**

A success response doesn't prove that. A gateway can remove the `cache_control` markers, which Claude Code sends to flag content for caching, and still return success. In that situation your entire conversation history is billed as uncached input on every single turn. The same loss occurs with a gateway that converts block-form system content into a plain string, because that conversion drops the marker too. To cache as you would at the provider's own endpoint, the gateway has to forward the markers unchanged.